`bundle_target_deleted` is the `type` of the response that the Claude Tag API (beta, Claude Enterprise organizations only) returns after a Bundle is detached. A Bundle target is one attachment of a Bundle, a named set of access, to a Slack channel or workspace. The response repeats the deleted target's `btgt_` ID in two fields, `bundle_target_id` and `id`, and Python SDK code can read the first as an attribute of the returned object.

```json
{
  "type": "bundle_target_deleted",
  "bundle_target_id": "btgt_011CZkZpBv9yQd6wKhAr8MnU1CZkZwPd5fSj8tMxUr3ZcH",
  "id": "btgt_011CZkZpBv9yQd6wKhAr8MnU1CZkZwPd5fSj8tMxUr3ZcH"
}
```